**Where's the line for a customer support assistant built on Claude? I can't tell if ours crosses it.**

The line is whether end customers can get anything beyond your help content. Claude Platform classifies a support assistant as non-promptable if it answers only from the developer's help content and declines everything else. It is promptable if end customers can also have it write code or an essay. Think about what your assistant does when someone in the support chat asks for a short script or a school essay. An assistant that declines, and otherwise sticks to your help content, is on the non-promptable side. One that writes the script or essay is promptable.